While writing a sync job for a newsroom's Slack, a developer passes a channel's Slack ID wherever the link between a Claude setup and that channel has to be identified. The same job also throws away its saved link IDs after every disconnect, on the guess that reconnecting produces new ones.

Both habits misread the Claude Tag API (beta, Claude Enterprise organizations only). The link is a Bundle target, the record of one Bundle attached to one Slack channel or workspace. Its target ID is opaque and is never the channel's or workspace's own ID, so the job has to use the target ID that the API gives it.

The saved IDs can stay. A given Bundle paired with a given channel or workspace always has the same target ID, and detaching and attaching again doesn't alter it.